Attaching a screenshot to a failed tool result doesn't work in the Claude Messages API. Once a `tool_result` is marked with `status: "failed"` or with `is_error: true`, text is the only type allowed in its `content`. Remove the image or other non-text block and describe the failure in words. A request that keeps such a block is rejected before Claude is called, with the 400 `invalid_request_error` "all content must be type `text` if `is_error` is true".